**Q: About 35 cents per coding task is all we can spend. Throttled-down Opus or regular Sonnet?**

Those two options landed close together on Anthropic's internal agentic-coding benchmark, a set of 370 repository tasks graded by the repositories' own tests:

| Configuration (no advisor model) | Score | Cost per attempt |
| --- | --- | --- |
| Claude Sonnet 5.5 at `high` effort, its default | 77.8% | $0.33 USD |
| Claude Opus 5.5 at `low` effort | 74.8% | $0.35 USD |

Claude Sonnet 5.5 came out 3 points higher and 2 cents cheaper. Read that gap knowing that each result comes from one attempt per task, and that each scored 369 of the 370 tasks after a setup-check failure.